Finding one message by keyword and reading a whole channel's history are different abilities in Slack. For public channels it hasn't joined, Claude has only the first: during a task it runs keyword searches across them, much as a teammate would use Slack search. Full history becomes readable only in channels where Claude has been added. These limits apply to Claude Tag, the product that puts Claude in a Slack workspace.